**New to user profiles on the Claude API. What's the simplest signal that Anthropic opened or ended a restriction on one? A timestamp, maybe?**

The obvious timestamp, `updated_at`, won't do it, since changes to `enforcement_status` and `enforcement_actions` don't reliably update it. Anthropic doesn't send webhook events for these changes either.

Keep your own snapshot. At regular intervals, list user profiles with `enforcement_status[]=restricted` and `enforcement_status[]=banned`, requesting pages until `next_page` is `null`. Compare each profile's `enforcement_status` and `enforcement_actions` with the values you stored on the previous run. A profile that has dropped out of the list either shows no open action or was deleted. On Claude Platform on AWS, the enforcement fields don't always report actions, so the comparison can miss them there.